**Architecture of the Chief of Staff Agent**

Anthropic's claude-cookbooks repository on GitHub has a `claude_agent_sdk` folder of recipes for building agents with the Claude Agent SDK. One example there is the Chief of Staff Agent, found in `claude_agent_sdk/chief_of_staff_agent`. Its design is documented in `flow_diagram.md` through two diagrams written in Mermaid, a text notation for diagrams. The first is a component graph declared with `graph TD`, and the second is a sequence diagram of the expected agent communication flow.

The component graph starts at the user, whose only link leads to the Chief of Staff Agent. From that main agent, six connections branch out:

1. `CLAUDE.md`, the file that serves as the agent's memory
2. the `financial_data/` directory
3. tools
4. slash commands
5. output styles
6. hooks

Only the tools branch continues further. It leads to the Task tool, which is the route by which the main agent hands work to a subagent, meaning a secondary agent that carries out a delegated job. Two subagents sit below the Task tool: a Financial Analyst and a Recruiter. The graph draws no direct link from the Chief of Staff to either of them, so both are reached through the Task tool.

At the bottom of the graph, each subagent connects to its own Python Scripts node. The longest paths therefore run from the user to the Chief of Staff, then to tools, the Task tool, one of the two subagents, and finally the Python scripts that the subagent runs.